Just as a rehearsal-planning agent finishes checking hall availability, the choir director writes "avoid Thursdays," and the tool loop decides it is time to remind the model to give a status update. Merging both into one string looks simplest.

For Claude Sonnet 5.5 they must stay apart. The model is trained to resist indirect prompt injection, malicious instructions that arrive through tool results or other content, and can misread a real user message as one. The arrangement that avoids the misread is:

1. The `tool_result` blocks, in a user message.
2. The director's words, as a text block in that same message after the last `tool_result`.
3. The reminder, in a separate mid-conversation system message that follows.

A harness notice and the user's words never share a block, and user text never goes inside a `tool_result`.